**Repeated writes to `POST /v1/organizations/plugin_marketplaces/{marketplace_id}`**

`POST /v1/organizations/plugin_marketplaces/{marketplace_id}` in the Claude Enterprise Plugins API changes nothing when the `default_installation_preference` you send equals the one already stored. One case departs from this rule. An organization marketplace that has never had a default displays `not_available` although no setting is stored behind it. The first write to such a marketplace is treated as a change whatever the value, `not_available` included.